**A diagnostic failure that fits no known cause**

Eitan looks after the self-hosted Agent Proxy for a small agency's Claude Code runners. With `/readyz` at 503 and heartbeats refused with 401 or 403, he ran the diagnostic as the proxy's account:

```bash
claude self-hosted-agent-proxy doctor
```

The `API:` line failed, but its message isn't about a wrong, expired, revoked, or unrecognized key. It doesn't mention an address that the environment disallows or one outside the organization's `allowed range` either.

For any other failure like this, Eitan follows a short sequence. He confirms that the proxy's machine, and not his own computer, reaches the Anthropic API. He waits, and then he runs `doctor` a second time. If the `API:` line still fails, he contacts his Anthropic account team.